Keeping Claude model inference within the United States costs 1.1x pricing for models released after February 1, 2026. This US-only option belongs to the data residency controls that the Claude API introduced on February 5, 2026, which let a developer choose where inference takes place. The choice of location is made with the `inference_geo` parameter.